While reading through a forecasting workflow, a research software engineer asks a practical question: when Claude writes up the finished simulation, what files can it see, and could it look something up online?

The sim_finalize prompt of the Clinical Trial Forecast skill (anthropics/life-sciences on GitHub) answers both. It places Claude in a sandboxed working directory that holds the accepted simulation: `simulate.py`, `params.json`, `results.json`, `sim_report.md`, `run_log.txt`, `brief.md` and a `figures/` folder. The tools on offer are Bash, with python3, numpy, scipy, pandas and matplotlib, plus Read, Write, Edit, Glob and Grep. The prompt states the limit plainly: "No network, no access outside this directory." So the write-up has to be built from the files already in that directory, and anything Claude computes runs locally with those Python libraries.